A logistics company runs a bot on a Linux server that draws a live map of delivery trucks. Tomás wants the bot to present that map to dispatchers in a video session, and the picture should come from his own program.

The Zoom Video SDK for Linux supports this through a custom share source. According to the singleton-hierarchy guide in the partner-built Zoom plugin (anthropics/knowledge-work-plugins), you create an `IZoomVideoSDKShareSource` object and pass it to `startSharingExternalSource(source)` on the Share Helper, the object that controls your own screen share.

```cpp
IZoomVideoSDKShareHelper* share = video_sdk_obj->getShareHelper();

IZoomVideoSDKShareSource* source = new MyShareSource();
share->startSharingExternalSource(source);
```

In this code, `video_sdk_obj` is the SDK singleton from `CreateZoomVideoSDKObj()`, and `MyShareSource` stands for the class that Tomás writes himself. The call belongs to the Share Helper because the map is the bot's own outgoing share.